**Q: Can't remember exact file paths in this repo. Does Claude Code have a way to look them up while I type?**

Yes. Type `@` and then press **Tab**, and Claude Code's autocomplete shows you every file in reach.

The `@` symbol is how you reference files in Claude Code: `@` followed by a path pulls that file directly into context, which saves pasting its contents into the prompt. References work for whole directories as well as single files. A finished prompt might look like this:

```
the styles in @src/components/Button.tsx look off, check against @docs/design-system.md
```